A 400 error when defining a custom tool for a Claude Managed Agents agent can come from what the tool is called. Naming your own tool `grep` or `edit` collides with a built-in agent tool and is rejected. Two prefixes are refused in the same way, namely `ant__` and `mcp__`. To fix the request, choose a value that avoids both prefixes and every built-in tool's name, and put it in the custom tool's `name` field.